The effort level is a Claude setting that affects token use: higher effort uses more tokens. A lower effort level suits routine tasks that don't need Claude's most thorough responses. Choosing it for such tasks conserves the context window, which is the amount of information Claude can work with in a single chat, and usage limits, which cap how much a person can use Claude over a period of time.